**Automatic image downscaling in the Claude API**

Automatic downscaling applies to any image that goes over a Claude model's limits, whether the edge limit in pixels or the limit on visual tokens (one per 28×28-pixel patch). The image is reduced before Claude sees it, and small details shrink along with everything else. For high-resolution-tier models such as claude-fable-5 and claude-sonnet-5, the thresholds are 2576 pixels and 4784 visual tokens; for standard-tier models, they are 1568 pixels and 1568 visual tokens.